# True or false: gateway settings in self-hosted Claude Managed Agents

Each statement concerns a self-hosted Claude Managed Agents server that sends model calls to a model gateway with `inference.provider: gateway`.

**1. Every gateway setting has an environment variable.**
False. `inference.gateway.model_map`, the required map from model IDs that agents can name to the IDs that the gateway expects, is file only. So are `inference.credentials.exchange.params` and `inference.credentials.exchange.headers`, two maps that customize the OAuth token exchange.

**2. Values in the model map may go unquoted.**
False. Quote all of them, and do the same in `exchange.headers`. The rule comes from `inference.headers`, where the server refuses to start on an unquoted value that YAML doesn't read as text, such as `true` or `0042`.

**3. The token exchange request can carry any number of extra parameters.**
False. `exchange.params` accepts up to 16.

**4. A custom credential header gets no `Bearer` prefix unless you ask for one.**
True. `inference.credentials.send_as.scheme` defaults to `Bearer` under the default header, `Authorization`. When `inference.credentials.send_as.header` names anything else, the default is no scheme.

**5. Forwarded session metadata can be trusted as it arrives.**
False. With the `oauth_exchange` supplier, `inference.credentials.assertion.forward_metadata` selects metadata keys, and their values appear as `session.metadata` in the body of the request to the callback that returns the signed assertion. They are whatever the API caller wrote. Verify them against your own records.

**6. You can choose the certificate authorities that the server trusts for the token endpoint.**
True. Point `inference.credentials.exchange.ca_file` at a PEM file that contains them.